A colleague sent Oskar, a product manager, an address for a homegrown reporting tool, and he added it to Claude. When the tool's chart view opens in his conversation, he notices the word **Unverified** and wonders whether something broke.

The chart view is the app of an interactive connector, which shows a connected service inside a Claude conversation. Claude can mark a connector **Unverified** while its app is open. That mark goes with the Custom label, one of the connector verification labels alongside Verified and Community. Custom means that the connector was added by its address and not from the Connectors directory, and that Anthropic hasn't reviewed it.

The connector's developer provides the app and is responsible for what it shows, so Oskar should rely on the chart view only as far as he trusts whoever built the reporting tool.